# Which alert rules to load for your Claude Code self-hosted fleet

Two kinds of fleet can run Claude Code cloud sessions in a self-hosted environment, which is in public beta on Team and Enterprise plans. A fixed fleet keeps a set number of runner replicas. On-demand runners follow demand, and the optional orchestrator starts runners as sessions queue. The fleet type decides which Prometheus rules you add.

**Begin with the sample rules.** They come in a `claude-code-self-hosted-runner` group and a `claude-code-self-hosted-orchestrator` group, one for each process. Treat their thresholds as initial values and adjust them to your fleet size and SLOs.

**Then add rules for lost runners, waiting sessions, or a down orchestrator.** These load beside the sample rules:

| Fleet | Extra rules |
| :- | :- |
| Fixed | `ClaudeRunnersBelowFloor` |
| On-demand | `ClaudeOrchestratorSessionsWaiting`, `ClaudeOrchestratorQueueWaitHigh`, `ClaudeOrchestratorAbsent` |

**If the fleet is fixed,** the critical alert `ClaudeRunnersBelowFloor` counts runners that are registered and scraped, and fires when that count stays under the floor (`2` here) with `for: 10m`:

```
(count(claude_code_self_hosted_runner_info{namespace="claude-runners"}) or vector(0)) < 2
```

**If runners are on demand,** leave that rule out, since a quiet period lowers the runner count and would set it off. Keep the critical sample alert `ClaudeOrchestratorDisconnected` loaded, which reports an orchestrator that cannot reach the Anthropic control plane. It matters because `ClaudeOrchestratorSessionsWaiting` is gated on the `connected` metric.

```yaml
- alert: ClaudeOrchestratorDisconnected
  expr: claude_code_self_hosted_orchestrator_connected == 0
  for: 2m
  labels: {severity: critical}
```